**How to expose your own Python MCP server through a Helm-installed tunnel**

This procedure uses Anthropic's Helm chart for MCP tunnels, in research preview on Claude Platform, with programmatic access (authentication through Workload Identity Federation).

**Write the server.** The sample used for tunnel testing is a workable skeleton. Replace its `hello` function with your own tools, each decorated with `@mcp.tool()`:

```python
from mcp.server import MCPServer

mcp = MCPServer("hello-server")

@mcp.tool()
def hello(name: str = "world") -> str:
    """Say hello to someone."""
    return f"Hello, {name}!"

if __name__ == "__main__":
    mcp.run(transport="streamable-http", host="0.0.0.0", port=9000, stateless_http=True)
```

Run it where the cluster can reach it, such as behind a Kubernetes Service.

**Prepare the release in order.**

1. Register the cluster's OIDC issuer and create a federation rule.
2. Save the chart defaults: `helm show values oci://us-docker.pkg.dev/anthropic-public-registry/charts/mcp-tunnel --version 2.1.0 > values.yaml`.
3. Edit `values.yaml` to configure tunnel attachment and routes.
4. Render the chart and review the manifests according to your organization's vetting practices, then install.

**Choose the tunnel in step 3.** Leave `tunnel.id` as `""` and the setup hook creates a tunnel during install. To reuse one made in the Claude Console, set it to that tunnel's `tnl_...` ID. Automatic creation exists only with programmatic access; manual provisioning starts from a Console-created tunnel plus its token and domain.

**Check the Service range in step 3 as well.** Certain managed Kubernetes distributions place the Service CIDR outside the standard private ranges. When your route points at an in-cluster Service on such a cluster, add `gateway.config.upstream.allowed_ips` to `values.yaml` to satisfy upstream IP validation.